Checking a balance, inspecting a transaction or a block, querying a smart contract and reading token metadata are all tasks that Claude can handle with one plugin. The same plugin also covers staking positions, governance proposals and domain resolution. These eight query types make up the stated scope of BlockchainQuery, which the Pocket Network Foundation provides for free and which is listed in the Claude marketplace.